A smart-home company builds a setup assistant on Claude and has a model draft the criteria for scoring its answers. One drafted line says a good answer must mention that the thermostat status call returns a battery field. It sounds plausible, and nobody on the team remembers whether it is true.

That line needs verification before it enters the grader. The build-eval workflow for Claude-powered apps treats a rubric, the set of criteria a judge scores against, as generated text that is as prone to hallucination as any other. Any criterion asserting a checkable fact, of the form "the API returns field X," should be confirmed against documentation or code first. The developer opens the thermostat service's reference or its response-building code and looks for the field. If it exists, the criterion stays. If it does not, the line is corrected or dropped, since it would otherwise punish accurate answers.